Closing down a wedding-seating planner, its sole developer figures that switching off the key in Azure Key Vault will wipe everything Claude ever processed for the app. It won't. That key is a customer-managed key (CMEK): one the company holds in its own key management service and Anthropic uses to encrypt the data of a Claude Platform workspace. Within about an hour of the key being disabled, Anthropic can no longer decrypt the data that the key protects. The data itself isn't deleted by revoking or disabling, and any read that happened before that point isn't undone. There's also a small set of records that stays outside the customer-managed key altogether, so the key's state doesn't govern those. The developer's shutdown notes should therefore describe this step as cutting off decryption of protected data, and shouldn't call it an erase.